**How do I find out who else invested in one of our portfolio companies, using Carta data in Claude?**

Use the carta-co-investors skill, which is part of the Carta Investors plugin on the Claude marketplace. The plugin's listing says the skill is meant for co-investor analysis or for asking who invested in a specific portfolio company, so your question matches its stated purpose. It produces an interactive co-investor report built from Carta SPA (stock purchase agreement) data and cap table data. The report has clickable portfolio drill-downs. The plugin as a whole works via the Carta MCP server.